**Choosing a model for a big offline run on the Claude Batch API. Are older versions cheaper in batch than the newest ones?**

Often the reverse. Batch prices per million tokens, input/output:

- **$4/$20:** Claude Fable 5.2, Mythos 5.2
- **$5/$25:** Fable 5.1, Mythos 5.1, Fable 5, Mythos 5
- **$2/$10:** Opus 5.6, Opus 5.5
- **$2.50/$12.50:** Opus 5, 4.8, 4.7, 4.6, 4.5
- **$1/$5:** Sonnet 5.6, 5.5, 5
- **$1.50/$7.50:** Sonnet 4.6
- **$0.50/$2.50:** Haiku 4.5

Opus 5.6 undercuts Opus 4.5, and Sonnet 5.6 undercuts Sonnet 4.6. These rates reflect the Batch API's 50 percent discount for asynchronous processing. The Mythos models have limited availability and are open only to organizations verified through Anthropic's verification programs.